A data engineer is building search over a product catalog and requests embeddings, which are numeric representations of text. His teammate's test script got back encoded strings, while his own got back long lists of decimals, and they cannot tell why the outputs differ.

The embedding format setting in the request explains it. A reference answer in the Claude Cookbook guide on retrieval augmented generation (July 2, 2024), a guide that builds its own system on Voyage AI embeddings, gives two ways to specify the format:

- Leave it unspecified, and embeddings come back as lists of floating-point numbers.
- Set it to "base64", and embeddings come back as Base64 encodings.

The teammate's script set "base64", and his own left the format alone. If their code expects lists of numbers, they should leave the format unspecified. They should set "base64" only when they want Base64 encodings.